# Worked example: a PowerShell Elicitation hook for Claude Code on Windows

A developer on Windows uses Claude Code with an MCP server called `issue-tracker`. Partway through tasks, the server sends an elicitation, meaning a request for user input, with one form field named `project_key`. The developer wants `DOCS` filled in without a dialog.

On Windows, the command hook launches `powershell.exe` and passes the script path in `args`. The matcher names the MCP server:

```json
{
  "hooks": {
    "Elicitation": [
      {
        "matcher": "issue-tracker",
        "hooks": [
          {
            "type": "command",
            "command": "powershell.exe",
            "args": [
              "-NoProfile",
              "-ExecutionPolicy",
              "Bypass",
              "-File",
              "${CLAUDE_PROJECT_DIR}/.claude/hooks/answer-project-key.ps1"
            ]
          }
        ]
      }
    ]
  }
}
```

The script, saved as `.claude/hooks/answer-project-key.ps1` in the project, parses the JSON request from stdin and collects the schema's field names:

```powershell
$request = [Console]::In.ReadToEnd() | ConvertFrom-Json
$fields = @($request.requested_schema.properties.PSObject.Properties.Name)

if ($fields.Count -eq 1 -and $fields[0] -eq 'project_key') {
  @{
    hookSpecificOutput = @{
      hookEventName = "Elicitation"
      action = "accept"
      content = @{ project_key = "DOCS" }
    }
  } | ConvertTo-Json -Depth 3
}
```

The key inside `content` is `project_key` because `content` takes its keys from the property names in `requested_schema`. Had the schema defined `username`, the answer would have been `"content": {"username": "alice"}`. When the condition holds, the server receives `accept` together with the supplied `content`. A form with different or additional fields fails the `if` test and gets no output, so the developer sees the dialog.

To check the result, the developer starts a session with `claude --debug` and assigns Claude work that makes the server ask for the key. The dialog stays closed, and a debug log line containing `Elicitation resolved by hook:` and `accept` confirms that the hook supplied the answer.